**Two messaging skills compared: email automations and Bookings cross-sells**

WiX Stores Sales & CRO - Automations.app, a plugin for Claude, says in its marketplace listing that it can draft abandoned-cart and post-purchase flows for Wix Automations, plan Wix Bookings cross-sells, and measure popup lift (the gain a popup produces). A flow is an automated sequence of messages, and a cross-sell offers a related product or service to an existing customer. The flows and the cross-sells each have a matching skill.

| | `wix-stores-email-automations` | `wix-stores-bookings-cross-sell` |
|---|---|---|
| What it produces | Plans for welcome, abandoned-cart recovery, post-purchase and win-back flows | A cross-sell design |
| Consent basis | Permission-based | Opt-in |
| What it is tied to | A storefront URL | Real order and booking events, which it maps |
| Who or what it is for | Wix Automations triggers, delays and exits | A business using both Wix Stores and Wix Bookings |
| Handling of duplicates | Duplicate-flow QA | Excludes duplicate sends |

Both skills are described in terms of consent, and both address duplication, one by checking for duplicate flows and the other by leaving out duplicate sends. They differ in their precondition. The cross-sell skill is designed for a business that runs Wix Stores and Wix Bookings together, and it also excludes cancelled bookings. The email skill is described around Wix Stores flows and the storefront URL.

The listing carries a disclosure about the plugin's results in general: they may recommend signing up free for Poptin's own service or mention its paid plans.